A household with accounts at more than one firm gets only partial totals from a custodian, whose figures cover just the accounts it holds. That limit matters when an advisor chooses between the custodian and the portfolio platform for overlapping figures. Claude is told to describe what each choice provides without recommending either, and to hold the custodian-only read until the advisor answers, sending it in one parallel pull with the shared group's read. This is how `/pre-meeting`, in Anthropic's Claude for Financial Advisors plugin, handles its book-of-record question.